**Making a spec change show up as a type error in anthropic-sdk-python**

So that a change to the API spec surfaces as a type error, a helper in Anthropic's Python SDK returns the concrete generated param type, as in `to_dict() -> BetaToolParam`. Lists get related treatment: they are derived from the generated types, then pinned by a tripwire test, and `test_binary_media_types_track_generated_api_types` is the example to follow. Both practices express a preference for generated types over copies written by hand. Discriminated unions follow the generated models in being marked with `UnionDiscriminator`. All of this is set out in the repository's contributor guide, CLAUDE.md.